Keep Alive Request, `msg_type` 12, is the heartbeat ping that a Zoom RTMS server sends to the client. Answering it is mandatory: the client must send a Keep Alive Response, `msg_type` 13. In the handler shown by the Zoom Plugin's RTMS connection reference, the reply echoes the `timestamp` of the request.

```javascript
ws.on('message', (data) => {
  const msg = JSON.parse(data);

  if (msg.msg_type === 12) {  // Keep Alive Request
    ws.send(JSON.stringify({
      msg_type: 13,  // Keep Alive Response
      timestamp: msg.timestamp
    }));
  }
});
```